The `anthropic_organization_users` data source and its singular counterpart, `anthropic_organization_user`, belong to the Anthropic Terraform provider, which is in beta. A configuration that uses either one adds personal details about organization members to Terraform state: their names, their emails, and their roles. State is plain text, so these details are readable there alongside the other organization data, such as the layout of workspaces and service accounts.